A developer building a sales-forecasting dashboard has a spreadsheet export, `data.csv`, on her server. She has been pasting rows into the chat message, and she would prefer to hand the agent the whole file to work on.

Claude Managed Agents takes input files through the Files API. In the TypeScript SDK, where both live under the `client.beta` namespace, she uploads the file before the session exists. A session is one run of an existing agent inside an environment. The upload returns an object whose `id` she then references when she creates that session.

```typescript
import Anthropic from "@anthropic-ai/sdk";
import fs from "fs";

const client = new Anthropic();

const file = await client.beta.files.upload({
  file: fs.createReadStream("data.csv"),
});
```

The value of `file.id` goes into the `file_id` field of an entry in the `resources` array of `client.beta.sessions.create`. The upload has to come first because the session needs that ID.